Nothing in the starting `app/` system of the fictional Tamberwick Home support desk ties a conversation to the signed-in customer. As a result, the `account` subagent reads and changes any account named in the chat, and any order number works for anyone. The answer key in anthropics/single-agent-loop-kit says this hard limit sits with the model but should move to the harness. Its single-loop version draws the customer from the session, offers tools no customer id field, and verifies orders, tracking ids and serial numbers against that customer in `single_loop/customer.py`.